The publishing script at a law-firm software vendor fails every build, because it insists on seeing a clean safety verdict in the upload response. Its author also cannot find where to pass a title for the new Claude add-on.

Both points follow from how the Plugins API (Claude Enterprise organizations only) handles `POST /v1/organizations/plugins`. The plugin's `name`, `display_name`, `description` and `manifest_version` are taken from the uploaded files, so the title is edited there and is not a request field.

When content scanning is on, the create response shows a scan that is still running:

```json
"content_scan": { "status": "processing", "assessment": null, "reason": null }
```

The verdict arrives asynchronously. The script should treat `processing` as normal and read the plugin again later with `GET /v1/organizations/plugins/{plugin_id}`, where `assessment` is set once `status` is `completed`.